A PHP application can describe the JSON it wants from Claude with a class. In the Claude PHP SDK, the structured outputs request names that class in the form `outputConfig: ['format' => MyClass::class]`. Two additions prepare the class for this role: it uses the trait `Anthropic\Lib\Concerns\StructuredOutputModelTrait`, and it implements the interface `Anthropic\Lib\Contracts\StructuredOutputModel`.

```php
use Anthropic\Lib\Concerns\StructuredOutputModelTrait;
use Anthropic\Lib\Contracts\StructuredOutputModel;

class MyClass implements StructuredOutputModel
{
    use StructuredOutputModelTrait;

    public string $plan_interest;
    public bool $demo_requested;
}

$client = new Client();
$message = $client->messages->create(
    maxTokens: 1024,
    messages: [['role' => 'user', 'content' => 'John wants an Enterprise demo. Extract the details.']],
    model: 'claude-opus-5-6',
    outputConfig: ['format' => MyClass::class],
);
```